**Hosts the agent proxy excludes: Anthropic API and package registries**

Anthropic's agent proxy, which adds network secrets (stored API keys or tokens) to requests from Claude Code cloud environments, never attaches one to requests for the Anthropic API or these public package registries:

* `api.anthropic.com`
* `registry.npmjs.org`
* `jsr.io`
* `npm.jsr.io`
* `pypi.org`
* `files.pythonhosted.org`
* `index.crates.io`
* `proxy.golang.org`

Listing one of these hosts on a secret doesn't change that.